**Money owed in and money owed out: two tool groups in the Xero plugin for Claude**

Among the tools of the Xero plugin in the Claude marketplace, two groups of four mirror each other by name. One concerns receivables, the money that customers owe a business. The other concerns payables, the money that a business owes, together with purchasing.

| Subject | Invoices and receivables | Bills, payables and purchasing |
|---|---|---|
| The documents themselves | `get_invoices` | `get_bills` |
| Repeating documents | `get_repeating_invoices` | `get_repeating_bills` |
| Aged balances | `get_aged_receivables` | `get_aged_payables` |
| No counterpart | `show_invoices_summary` | `get_purchase_orders` |

Three rows pair up exactly. Invoices match bills, repeating invoices match repeating bills, and aged receivables match aged payables. In accounting, "aged" means that unpaid amounts are arranged by how long they have been outstanding.

The last row is where the groups part. The invoice side has `show_invoices_summary`, and no tool with a matching name for bills is listed. The purchasing side has `get_purchase_orders`, which has no partner among the invoice and receivables tools.

Both groups work under the same access terms. Claude's connection to Xero is read-only, so these eight tools are for looking at invoices, bills, balances and purchase orders rather than changing them. The marketplace listing also says that retrieved data serves only to answer the user's questions and that it is never stored from one session to the next.